**Clear OAuth button and icon (MCP Inspector web client)**

**Clear OAuth** appears in two places in the MCP Inspector web client for any MCP (Model Context Protocol) server that has stored credentials. One is a button on the server's card in the server list. The other is an icon in the header, next to **Disconnect**. The condition is stored credentials, not a live connection: the controls are present whether the server is connected or not.